The Claude Security public beta brought several additions to Anthropic's vulnerability scanner. Teams can schedule scans and target a scan at a particular directory within a repository. They can dismiss findings with documented reasons, so that future reviewers can trust prior triage decisions. Findings can be exported as CSV or Markdown for existing tracking and audit systems, and scan results can be sent to Slack, Jira or other tools via webhooks.